Attribution and record-keeping are two disciplines required by eval hill-climbing, the round-by-round improvement of a Claude-powered app that `/claude-api hillclimb` starts. Attribution means knowing which change to the codebase produced which effect on the eval. Record-keeping means maintaining a clean account of what was tried. They sit beside two other requirements: reading the actual transcripts, and not tuning on the same cases that are used for scoring.